**Which scopes let me invite someone with the `managed` role?**

*We automate onboarding for Claude Enterprise. The Enterprise Admin API key has `write:members`, which I know covers invites and role changes. Is that all it takes to give a new hire the `managed` role and put them in a group?*

You need a second scope. Assigning the `managed` role requires the key to hold `write:members` and `write:rbac_groups` together, whether the assignment happens on an invite or on a role change for an existing member.

Those two scopes are also what it takes to assign groups on an invite, so the pair covers both halves of your onboarding step. Both belong to Admin API user management: `write:members` handles roles, removals and invites, while `write:rbac_groups` handles groups and their membership.